**Managed Agents, no async tools: a tool needed approval. Which turn gets its span?**

The turn that starts because of the confirmation. In Claude Managed Agents without async tools, the Claude API places an OpenTelemetry tool span under the `anthropic.session.turn` span for the turn in which the tool runs. A turn begins when the session thread enters the `running` state and ends when it leaves that state. For a tool use that waits for a `user.tool_confirmation` event, the tool runs in the turn that the confirmation triggers, so look there for its span. If your application denies the use in that event, the API emits no tool span.